# How to install Claude Code on macOS, Linux or WSL

These steps use the native installer, which is the recommended way to get Claude Code. A native installation updates itself in the background, so it stays on the latest version with no upgrade command to remember.

**1. Run the installer.** Open a terminal and paste this line. It is the same on macOS, on Linux and inside WSL, the Linux environment on Windows:

```bash
curl -fsSL https://claude.ai/install.sh | bash
```

**2. Wait through the silence.** No progress is displayed while Claude Code downloads. A quiet terminal at this stage is expected, so let the installer finish.

**3. Verify in a new window.** Once the installer is done, open a new terminal window and run:

```bash
claude --version
```

A version number means the installation works. If the shell answers `command not found` for `claude`, check your PATH, the list of directories where the shell looks for programs.

**4. Start working.** Open a terminal in the project you want to work on and type:

```bash
claude
```

An interactive Claude Code session opens in that terminal.

**If you would rather avoid the terminal.** The Desktop app offers Claude Code through a graphical interface, with no terminal involved. Downloads exist for macOS, Windows and Linux.